**Q: Thread was on Sonnet. Ran `!fast`, then `!fast off`. Footer still says Opus. Bug?**

No, that is expected in Claude Tag (Claude in Slack). The `!fast` command turns on fast mode, which gives a thread faster output at a higher cost per token. When the thread is on a model other than Opus, such as Sonnet, `!fast` also moves it to the newest Opus model among the models your organization allows.

Sending `!fast off` ends fast mode but doesn't undo the model change, so the thread stays on that Opus model. To get back to Sonnet, ask Claude in the thread to switch models. The footer of each reply names the model that handled it, so you can check the result there.